When an agent in the Claude Managed Agents beta needs only a model choice, a plain ID string is enough. When it also needs a speed, an effort level or an inference geo, an object carries those values next to `id`. Both shapes go into the same required field, `model`, shown here as Python SDK argument values:

```python
model="claude-opus-5-6"

model={"id": "claude-opus-5-6", "speed": "standard", "effort": "high", "inference_geo": "global"}
```